Valuation calls and the administrator remain with the human team in Anthropic's division of back-office work at an investment firm. The routine tasks that pass to Claude are fee checks, close prep and shadow tie-outs of NAV, meaning net asset value. Anthropic's guide "The AI investment firm" sets out this arrangement for the fund finance and treasury seat.